**How do I check from the command line whether a session is idle?**

*Self-hosted Claude Managed Agents. I'm about to run a script that sends a message and quits once the turn finishes. I'd like to know first that nothing is in flight.*

Pass the session ID to the `ant` CLI, in the terminal pointed at your server:

```bash
ant beta:sessions connect sesn_011CZkZAtmR3yMPDzynEDxu7
```

That command follows the session in your terminal and shows its status. The browser console on your server shows the status as well.

The check is needed because your script stops reading when a turn ends. If an earlier turn is still running, the end of that turn can stop your loop before the reply to the new message arrives. Run the script once the status is idle.